Subtitles from a film-festival translation tool sometimes miss a joke, and the PHP developer wants the traces of its Claude calls to record content and to go through a tracer provider built for this tool. His first draft put both settings side by side in a flat array.

In the Anthropic PHP SDK, the two keys of the `openTelemetry` client option sit at different depths. `tracerProvider` is top-level and picks the specific provider, the OpenTelemetry object that creates and handles spans. `contentMode` is nested one level down under `traces`, and the value `'content'` records content.

```php
use Anthropic\Client;

$client = new Client(
    openTelemetry: [
        'tracerProvider' => $tracerProvider,
        'traces' => ['contentMode' => 'content'],
    ],
);
```

His correction is to move `contentMode` into a `traces` array and leave `tracerProvider` where it was.